Once a background test run finishes without an error, Claude needs its output, such as "api: 227 passed, 1 failed (test_login)". Anthropic's async tool loop tutorial, in its Python program for the Messages API, puts that text in `content` and attaches the same `tool_use_id` that the call had when it started. It leaves `status` out altogether. A `tool_result` block with just `type`, `tool_use_id` and `content` is the program's final result for a call that succeeded.